A greenhouse-control startup got halfway through its first file-editing test. Claude had asked to see a folder of watering profiles, the app had listed it, and the developer then started a brand-new chat with the listing pasted in as plain prose.

The text editor tool on Claude Platform has a defined way to hand results back. When a model such as `claude-opus-5-6` sends the `view` command in a `tool_use` content block, the application extracts the path from that request, then reads the file or lists the directory. If `max_characters` was set (available with `text_editor_20250728` and later), it truncates file contents to that length. It then continues the same conversation through the Messages API, adding a new message with the role `user` that contains a `tool_result` content block, the block that carries a tool's output. The folder listing belongs in that block.